# Feasibility brief: can our research assistant run on Managed Agents sessions?

**Question.** The product needs an assistant that remembers earlier turns while a user refines a request over several interactions.

**Fit.** Claude Managed Agents provides this through sessions. A session is an instance of an agent within an environment, and it maintains conversation history from one interaction to the next. We would create the agent and the environment as separate resources, then reference both from each session.

**Maturity and hosting.** The feature is in beta everywhere it is offered, using the beta header `managed-agents-2026-04-01`. Four platforms support it: the Claude API, Claude Platform on AWS, Claude Models on Google Cloud (Anthropic managed) and Amazon Bedrock. Choosing Bedrock adds work, because most standard session samples must be changed, some parts do not apply, and the separate Claude Managed Agents for Amazon Bedrock documentation should be read first.

**Model choice.**

| Family | Supported IDs |
| --- | --- |
| Fable | `claude-fable-5-2`, `claude-fable-5-1`, `claude-fable-5` |
| Mythos | `claude-mythos-5-2`, `claude-mythos-5-1`, `claude-mythos-5`, `claude-mythos-preview` |
| Opus | `claude-opus-5-6`, `claude-opus-5-5`, `claude-opus-5`, `claude-opus-4-8`, `claude-opus-4-7`, `claude-opus-4-6`, `claude-opus-4-5-20251101` |
| Sonnet | `claude-sonnet-5-6`, `claude-sonnet-5-5`, `claude-sonnet-5`, `claude-sonnet-4-6` |
| Haiku | `claude-haiku-5-5`, `claude-haiku-4-5-20251001` |

**Stored data.** Sessions are stateful resources, and a transcript persists until we delete it, so deletion is our job. Sessions are not eligible for zero data retention (ZDR). The single exception is self-hosted Managed Agents under Legacy ZDR.

**Finding.** Sessions supply the conversation history the assistant needs, in beta, with any of the models listed above.